# Why Zoom Video SDK Callbacks Depend on the Windows Message Loop

The GitHub repository anthropics/knowledge-work-plugins holds, in its partner-built/zoom-plugin directory, the Zoom plugin: a Claude plugin for planning, building and debugging Zoom integrations. Among the files of its video-sdk skill is a Windows troubleshooting guide, windows-message-loop.md, devoted to one problem, Zoom Video SDK callbacks that don't fire.

A callback is a method of the application that the SDK invokes when something happens, such as `onSessionJoin` or `onUserJoin`. The guide ranks a missing Windows message loop as the #1 cause of these callbacks staying silent, and it tells developers with this problem that they are "almost certainly" missing the loop. The typical symptom is that `joinSession()` returns success, yet `onSessionJoin()` never fires.

The explanation lies in how the SDK delivers events on Windows. It dispatches callbacks through Windows messaging, and delivery has five steps:

1. An SDK event occurs, for example a user joins or video starts.
2. The SDK posts a message to the thread's message queue.
3. The application's message loop calls `PeekMessage` or `GetMessage`.
4. The message is dispatched.
5. The callback fires.

Step 3 is performed by the application's own loop. Without that loop step 3 never happens, the posted messages are never processed, and no callback ever runs.

The remedy the guide prescribes is a loop of `PeekMessage`, `TranslateMessage` and `DispatchMessage` placed on the same thread that calls `joinSession()`. Its summary of that requirement ends with the words "This is NOT optional."